**"Vocabulary & anticipated challenges" in `k12-lesson-plan-creation`**

"Vocabulary & anticipated challenges" is the third section of a math lesson plan under the `k12-lesson-plan-creation` skill in Anthropic's k12-teacher-skills repository. It lists 3–5 key terms, each with a brief definition. It then covers 2–3 misconceptions, and every misconception is written in the same three parts: *What students do*, *Why it happens* and *Teacher move*.